A property-management firm runs maintenance-scheduling agents on self-hosted Claude Managed Agents, and the deployment uses workload authorization grants. Last month the team removed some access. Now an upgrade has caused a problem they can't fix, and the on-call engineer plans to go straight back to the earlier release.

He should pause first. Returning to the release that ran before an upgrade is called a rollback, and it carries two specific risks for a deployment with workload authorization grants. The grants' credentials can be lost, and access that the team took away can come back.

For that reason, grants have their own rollback rules. The engineer reads those rules before continuing with any other rollback step. In this firm's case, the concern is concrete: skipping them could revive the access removed last month or leave the grants without their credentials.